**Okta wants an exact port in the redirect URI. Claude Desktop seems to pick a different one each sign-in. Fix?**

Set `redirectPort` in `inferenceVertexWorkforceOidc`, the object in Claude Desktop on 3P (since 1.10628.0) that describes your OpenID Connect provider for Vertex Workforce Identity sign-in. This integer fixes the loopback port (a port on the user's own machine) for the sign-in redirect. When it is unset, the app takes a free port each time.

Providers that require an exact port match, such as Okta, need it set. Register `http://127.0.0.1:<port>/callback` there with the same port, or `http://localhost:<port>/callback` if `redirectHost` is `localhost`. For Entra ID, leave `redirectPort` unset, since Entra ID accepts any loopback port.